**Test plan: five checks for a PHP codebase adopting Claude API version `2026-10-21`**

The Claude PHP SDK for this API version has three message classes, one per role, and no object is a `MessageParam` any longer. Exercise each path below before release.

**1. The factory returns a role class.** `MessageParam::with()` remains, and named arguments work as before.

```php
$m = MessageParam::with(role: 'user', content: 'Hello, Claude');
assert($m instanceof UserMessageParam);
assert(!($m instanceof MessageParam));
```

**2. Positional calls put `role` first.** Run every positional `with()` call. `MessageParam::with('Hello, Claude', 'user')` throws `UnhandledMatchError`, which PHPStan will not have warned about. With a list as `content` or an enum case as `role`, the error is a `TypeError`. Swap the two arguments, or call `UserMessageParam::with('Hello, Claude')`, which takes no `role`.

**3. Signatures name the three classes.** A parameter or return type of `MessageParam` produces a `TypeError`.

```php
function send(UserMessageParam|AssistantMessageParam|SystemMessageParam $message): void {}
```

**4. Removed methods.** `MessageParam::fromArray()` and `(new MessageParam())->withContent()` throw "Call to undefined method". Move those calls to the class for the role, which sets `role` on its own.

**5. Beta-only fields survive where expected.** `clearAt` and `outputConfig` exist only on `BetaSystemMessageParam`. If a helper passes them to `BetaMessageParam::with()` for a user or assistant message, the method drops them, so confirm that no code expects to read them back. The Ruby SDK v2 has the same restriction: calling `clear_at` or `output_config` on a user or assistant message raises `NoMethodError` there.